**Finding out which subscriptions an MCP server accepted**

A Model Context Protocol (MCP) client can request a notification type that the server does not support, such as `promptsListChanged` on a server with no prompts. The server leaves that type out of the set it agrees to honor. The client sees this set in the `notifications` param of the message sent first after `subscriptions/listen`. SEP-2575 ("Make MCP Stateless", Final, created 2025-06-18) calls that message `SubscriptionsAcknowledgedNotification`, with method `notifications/subscriptions/acknowledged`. Changes since finalization are in the current specification.